**I copied my Claude Instructions out of Excel as a backup. I assume that covers Word and Outlook too, since it's the same add-in?**

It covers only Excel. With Claude for M365, each Office app keeps its own Instructions, so you need a copy from every app you use. In each one, open **⋮ > Settings** and copy the text under **Instructions** into a document. In Outlook, also copy the text under **Writing style**.

The reason to do this is that a Microsoft 365 update on Windows can open the add-in on empty storage, which leaves those fields blank. With your document at hand, you can enter the text again in each app.